**Trailing slashes in canonical MCP server URIs**

The canonical URI of a Model Context Protocol (MCP) server, used as the OAuth `resource` value, normally ends without a trailing slash. RFC 3986 accepts both `https://mcp.example.com/` and `https://mcp.example.com` as valid absolute URIs, but version 2026-07-28 of the MCP authorization specification says implementations SHOULD consistently use the second form for better interoperability. The exception is a resource for which the trailing slash is semantically significant.